**If I just paste a PDF link into my prompt text, is that how Claude's citations feature picks it up?**

The citations feature on the Claude API works on `document` blocks, so put the link in one, using a `url` source, and follow it with a `text` block that carries the question. With the Python SDK:

```python
response = client.messages.create(
    model="claude-opus-5-6",
    max_tokens=1024,
    messages=[
        {
            "role": "user",
            "content": [
                {
                    "type": "document",
                    "source": {
                        "type": "url",
                        "url": "https://assets.anthropic.com/m/1cd9d098ac3e6467/original/Claude-3-Model-Card-October-Addendum.pdf",
                    },
                    "citations": {"enabled": True},
                },
                {"type": "text", "text": "Summarize this document."},
            ],
        }
    ],
)
```

No base64 step is involved. The API extracts the PDF's text, chunks it into sentences and returns page-based citations, provided the file has extractable text.